The Zoom plugin's Probe SDK runbook states a firm rule about leaving a page: "Always stop active diagnostics before page unload/navigation." The rule opens step 5, "Confirm Cleanup + Upgrade Posture". In the lifecycle order that the same runbook gives for the Zoom Probe SDK, the calls made on exit are `stopToDiagnose*` and `cleanup()`. The runbook is in the partner-built Zoom plugin of Anthropic's knowledge-work-plugins repository.